A product manager hands engineers a list of Model Context Protocol (MCP) tool names that read like menu labels, including `Export data, monthly`. One engineer objects but needs a reason beyond personal taste.

The reason is in SEP-986, the MCP proposal on tool name format (created 2025-07-16, Final status). It says that tool names SHOULD NOT contain spaces, commas or other special characters, and it explains that restricting spaces and commas avoids parsing issues and ambiguity. The proposed label contains both. The team can separate words with characters that the proposal allows, such as an underscore or a dash, which gives `export_data_monthly` or `export-data-monthly`.

SEP-986 is kept as a historical record and does not include protocol changes made after it was finalized. The team should rely on the current MCP specification and its changelog for authoritative requirements.